`client.messages.batches.results(batch_id)` in the Anthropic Python SDK yields the result entries of a Claude batch, a set of Messages API requests run asynchronously. Given the ID of a batch that has ended, loop over the entries and keep those whose result type is `succeeded` and whose stop reason is `refusal`. Those are the requests that a safety classifier declined.

```python
client = anthropic.Anthropic()
batch_id = os.environ["MESSAGE_BATCH_ID"]

for entry in client.messages.batches.results(batch_id):
    result = entry.result
    if result.type == "succeeded" and result.message.stop_reason == "refusal":
        print(entry.custom_id)
```